**`cited_text` beside `text`: evidence and claim**

`cited_text` sits inside each citation and reproduces the exact passage from the document. One level up, the block's `text` is the claim as Claude phrased it for the answer. The Claude API does not count `cited_text` toward output tokens.

```json
{
  "type": "text",
  "text": "the sky is blue",
  "citations": [
    {
      "type": "char_location",
      "cited_text": "The sky is blue.",
      "document_index": 0,
      "document_title": "Example Document",
      "start_char_index": 20,
      "end_char_index": 36
    }
  ]
}
```

The capital letter and the period appear only in the quoted passage.